**Q: Checking my understanding of the road trip planner: each vendor host has to be allowed in two places, the environment and the credential?**

That's right. In the road trip planner quickstart in `anthropics/claude-quickstarts`, the planner agent calls the National Park Service and Windy APIs with keys held in a vault. For those calls to work, the Managed Agents environment's `allowed_hosts` must list the vendor host, and each vault credential's `allowed_hosts` must list it too.

Both lists use exact hosts with no wildcards. The quickstart's CLAUDE.md notes that dropping either entry makes the vendor calls fail, and that they fail differently depending on which list lost the host.